A security reviewer reads a proposal for an agent that visits unfamiliar websites and asks what happens if a page contains text telling the agent to do something else. The README of Anthropic's browser-use-demo quickstart warns about this risk, which is called prompt injection. Its statement, made about Claude without naming a model version, is: "In some circumstances, Claude will follow commands found in content even if it conflicts with the user's instructions." The examples given are instructions on webpages or contained in images, which may override user instructions or cause Claude to make mistakes. The README's suggestion is to take precautions that isolate Claude from sensitive data and actions. The reviewer can apply this by checking which data and actions the proposed agent could reach while it reads outside content.